A plant controller asks for last month's production and ERP data pulled together, and she wants to know whether the totals in the summary were actually counted or just estimated in passing. In Anthropic's Claude for Manufacturing plugin, the `data-consolidate` skill answers this in Step 7 of its workflow. Claude is told to count every figure in the data quality report in code and to place it in the figures block, defined in `../../shared/computed-figures.md`.

The counted figures are:

- rows in
- rows joined
- matched exactly
- matched after normalization
- rows awaiting a proposed fix
- records per mismatch class
- rows per integrity flag
- actuals rows flagged `probable_standard`, meaning the recorded hours look like the routing's standard posted by the ERP rather than real shop time

The report's stat tiles and prose then quote that block.